A data engineer named Joaquín is studying how an agent that wakes once a day can know what it did yesterday. He wants to find the instructions and see what gets loaded first.

In the Daily brief quickstart from anthropics/claude-quickstarts, the run steps are the body of `agents/daily-brief/agent.md`, and the README says they are worth reading in full. The first step tells the agent to read `preferences.md` fresh, and to stop if that file says stop. The second tells it to read its state, which has four parts: `bookmarks.json`, which records where each source was last read; `ledger.md`, which records what was already reported; `notes.md`; and the last run record. These two steps come before the agent reads any Slack channel or GitHub repository, which gives Joaquín his answer about where the continuity comes from.